**Running the reconciliation without a calendar reminder**

Kwame, who manages the close for a property management firm, relies on a phone alarm to remember the headcount tie-out. When he is in meetings, it slips by a day.

A scheduled task in Claude Cowork can run his saved skill for him. A skill is a task saved with the user's own rules, and his is called `/headcount-recon`. There are two ways to begin: ask Claude to set up a scheduled task, or open **Scheduled** in the sidebar. The skill then runs automatically against the newest roster and payroll, so headcount ties on the same day every close.

One condition applies. If the scheduled task uses a folder on his computer, Kwame must keep the computer on and awake with the Claude desktop app open so Claude can access that folder.